**Path depth and length limits in plugin uploads**

Path limits in the Plugins API govern files uploaded as a plugin or version to a Claude Enterprise organization:

| Measure | Maximum |
| --- | --- |
| Path depth | 12 levels |
| Path length | 472 characters |
| File name length | 255 characters |

Depth counts the file name as a level, along with any top-level folder that wraps the archive. That wrapping folder also counts toward the 472 characters.